To learn a Zoom Video SDK session's name, start and end times, total minutes and head count, a developer needs five response fields: `session_name`, `start_time`, `end_time`, `duration` and `participant_count`. The Zoom plugin's billing-minutes guide in anthropics/knowledge-work-plugins treats `duration` as total session minutes and obtains all five, with a bearer access token, from `GET https://api.zoom.us/v2/videosdk/sessions/{sessionId}`.

```javascript
const response = await axios.get(
  `https://api.zoom.us/v2/videosdk/sessions/${sessionId}`,
  {
    headers: { 'Authorization': `Bearer ${accessToken}` }
  }
);
```